**New to this: can a Claude Workspace's stored data be encrypted with a key we manage ourselves? Which field shows that?**

Yes, through a customer-managed encryption key (CMEK), and the field is `external_key_id`. It appears both in the request body of the Claude API's Create Workspace endpoint and in the returned `BetaWorkspace` object, where it is a string or null. The value is the ID of a CMEK configuration, and when it is set, data stored for that Workspace is encrypted with the referenced key.

CMEK has to be enabled for your organization before you can set the field. Key configurations are created with the External Keys API. On Claude Platform on AWS, the value for an AWS KMS key is the key's ARN. Choose carefully, since an attached key can't be detached or replaced.